An archived workspace that uses a customer-managed encryption key (CMEK) blocks removal of that key's record from Claude, just as an active workspace does. The record, which points to the key held in your own key management service, can be removed only when no workspace at all uses the key. Removal is irreversible, and the Claude Console labels it **Delete encryption key**.